**Q: I'm a paralegal still learning NDAs. Which confidentiality exceptions does the nda-review skill in Anthropic's commercial-legal plugin expect to see, and is missing one fatal?**

The skill calls these exceptions carveouts and lists five typically present in an NDA:

1. Information that is or becomes public, other than through breach
2. Information the receiving party already had
3. Information independently developed without reference to the confidential information
4. Information received from a third party without restriction
5. Information required to be disclosed by law or court order, with notice to the discloser where legally permitted

The skill doesn't fix the result of a missing carveout. Which ones are required, what wording variations are acceptable and what happens when one is absent are questions for the team's playbook in `~/.claude/plugins/config/claude-for-legal/commercial-legal/CLAUDE.md`.